Parsing depends on having complete text, and a response that Claude declined does not provide it. For that reason the deployed `classify_support_request()` function, from Anthropic's Python ticket routing example, inspects the Claude API response first and halts with an error if the request was declined. Only after that guard does it look for the summary and the intent. The field that signals the decline is `message.stop_reason`, with the value `"refusal"`:

```python
if message.stop_reason == "refusal":
    raise RuntimeError("Claude declined to classify this ticket.")
```